**How close to real time is the Claude for Government Analytics API? I want to know when a row is safe to store.**

The figures are one to two hours behind. Each response has a `data_refreshed_at` field, the time that the figures run up to. A request sent at 15:30 UTC, for example, returns usage up to 14:00.

Compare each row's `ending_at` with that field. When `ending_at` is later than `data_refreshed_at`, the row covers only part of its period, so read it again later. When `data_refreshed_at` is `null`, no usage in the range is available yet.

Even an hour that has passed can still rise, because a request to Claude is counted when it ends, in the hour it started.